**Tracing a failed sign-in back to endpoint discovery**

When sign-in to an MCP server behind a Claude Enterprise MCP tunnel fails, check whether the OAuth authorization server is private or public. If private, look at the hostnames it advertises: internal ones are usual, and they stop the sign-in. If public, check for a source-IP allowlist that leaves out Anthropic's outbound IP addresses. Either condition defeats Claude's default way of finding endpoints, which is to read the URLs from the MCP server's `/.well-known/oauth-protected-resource` and from the authorization server's metadata.